**After an error I tried looping over the same tool runner again and got nowhere. Will starting over re-run the tools that already finished?**

A consumed runner cannot be iterated twice, but you don't have to start over. In the Claude TypeScript SDK's beta tool runner, `runner.params` holds the conversation so far, without the failed turn, so a new runner built from it does not repeat completed tool calls. Wrap the loop, rethrow API errors, and cap consecutive failures. Unparseable tool input and a dropped connection are not `APIError`s, so both get retried.

```typescript
for (let attempt = 0; ; attempt++) {
  try {
    for await (const messageStream of runner) {
      const message = await messageStream.finalMessage();
      attempt = 0; // cap counts consecutive failures
      // check message.stop_reason here
    }
    break;
  } catch (err) {
    if (err instanceof Anthropic.APIError || attempt >= 2) throw err;
    runner = client.beta.messages.toolRunner({ ...runner.params });
  }
}
```

Rethrow errors from your own `stop_reason` checks too.